Tomasz runs a warehouse team and asked when the new shift pattern starts. The announcement turned up in an email, a chat thread and a shared document. He would rather not read it three times, but he worries that collapsing the copies will drop the one detail that appeared only in chat.

The knowledge-synthesis skill in Anthropic's enterprise-search plugin tells Claude how to merge such cross-source duplicates, meaning the same information found in several tools. Claude combines them into a single narrative item and cites every source where the information appeared. It uses the most complete version as the primary text, then adds the unique details from each source.

For Tomasz, if the email is the fullest account, it forms the body of the answer. The chat-only detail is added to it, and all three locations are cited.